**Confirming whose organization a profile is linked to**

The way to confirm that a linked Claude organization belongs to a customer is to ask the customer. In the linked billing beta of Claude Platform OAuth, a user profile can show as **Linked**, yet Anthropic doesn't display the organization behind it. The linking error about an existing connection won't settle the matter either, since the profile that holds the connection goes unnamed in `user_profile_already_linked`.